A keyword that exists in the Ruby code but is missing from a type signature is something that reviewers, not tools, catch in the Anthropic SDK for Ruby. Steep's `steep check` looks only at the RBS files, and Sorbet looks at its own signatures plus `examples/`, so neither is checked against the implementation. The gap comes from the gem carrying generated code three times: YARD-documented Ruby for Solargraph in `lib/`, signatures for Sorbet and Tapioca in `rbi/`, and signatures for Steep and ruby-lsp in `sig/`.